**`/config` in Claude Code cloud sessions**

`/config`, entered in a Claude Code cloud session in the browser at claude.ai/code, opens **Settings > Code**. Changing a setting for the cloud session itself is done elsewhere. One way is to set an environment variable on the session's cloud environment, the saved configuration that controls network access, environment variables, and setup scripts. The other way works in a session that reads the repository's `.claude/settings.json`: commit the key to that file instead.